`version` identifies one server-side revision of an agent in Claude Managed Agents (beta). A new one is produced by each update that changes the agent. Passing the value in the `agent` object when creating a session pins that session to the revision, which lets you promote or roll back without a deploy. A pinned session in Python:

```python
session = client.beta.sessions.create(
    agent={"type": "agent", "id": agent.id, "version": agent.version},
    environment_id=environment.id,
)
```